Claude Cowork supports OpenTelemetry, which lets admins export usage and tool activity out of the product. The data can go to Datadog, Splunk, or whatever backend the organization runs. Anthropic's Claude Cowork deployment guide mentions this capability alongside its advice on the pre-pilot security review, in which security teams look at auditability options.